Hana manages the desktop fleet at an architecture firm and plans to switch every laptop from the cloud-provider version of Claude Desktop to Claude Enterprise with one configuration push on Friday evening. Her colleague asks whether that skips anything.

It does. The Claude Desktop migration from a cloud provider to Claude Enterprise has five steps:

1. Check what is migrated and which security controls stop applying.
2. Prepare the computers and the organization's settings.
3. Change the configuration, on a few computers first.
4. Send users the steps each of them follows.
5. Check that each computer has finished migrating.

The first step matters because cloud provider controls don't apply in Claude Enterprise. The third step rules out Hana's single push, since the change starts on a small group of machines.